The Productivity plugin, available in the Claude marketplace, is built from three components: task management, workplace memory, and a visual dashboard. According to its listing, these three parts together give Claude a persistent understanding of the user's work. Workplace memory here refers to the important context about a person's work that the plugin builds up.